**A label, a baseline response or a rubric: one field**

Three evals of Claude-powered apps can need three different things per case. A classifier graded by code needs the literal label to match. A migration test, in which a judge model compares a new output with an old one, needs the baseline response. A summarizer scored by a judge model against written criteria might need rubric text specific to that case. These methods are the programmatic check, pairwise comparison and the pointwise rubric, and each can keep its per-case material in the case's `expected` field.